A site reliability engineer, Mei, is tired of approving every small step her background assistant takes, yet she doesn't want it doing something destructive at 3 a.m. She is looking for a middle ground.

Anthropic's guide "Building always-on agents" says such an agent should be able to work without constant user input, and that Anthropic has already tackled a version of this problem with auto mode in Claude Code. Auto mode uses classifiers to review higher-risk actions. It blocks the ones the classifiers identify as dangerous, so Claude can find a safer approach.

The guide attaches a limit: "User review, however, is still necessary for the most important decisions." For Mei, classifier review can reduce routine approvals, while the most important actions should still come to her, for instance through a deferred tool call, which ends the run and waits for her answer.